Imagine a Claude Platform organization whose Activity Feed was disabled for a week and then re-enabled. Any Access Transparency events from that week, which mark views of data by someone at Anthropic, are now readable because recording never stopped. The organization's other activity from those days was never captured and is gone for good. Both outcomes follow from turning off the Compliance API.